# Questions and Answers on the Rules of k12-lesson-plan-creation

These answers concern `k12-lesson-plan-creation`, the lesson-planning skill for K-12 teachers in Anthropic's anthropics/k12-teacher-skills repository.

**Can Claude skip the subject reference file and draft straight away?**
The skill forbids it. Each subject has a reference file, such as `references/ela.md` for ELA, and loading the matching one is mandatory. In the skill's words, "Drafting a lesson without first reading the subject reference is a critical failure."

**Why does that file matter so much?**
It holds the complete subject-specific instructions: the priorities for clarifying questions, curriculum branching, grade-band structures, section structure, non-negotiables and what belongs on each page.

**Where does curriculum guidance live?**
It sits inline in the subject files, each of which carries its curriculum's structures and language. The mapping is one to one, with Illustrative Mathematics tied to math and OpenSciEd tied to science.

**What if a teacher uses some other curriculum?**
When the subject file doesn't cover it, the skill tells Claude to follow that file's "no curriculum named" path. Claude is not to fake terminology specific to the curriculum.

**Should the teacher hear about these reference files?**
No. The skill restricts Claude to teacher language, which names what the teacher receives and never mentions file names, tool names, "JSON", "rendering" or "artboards". If something goes wrong, the message is that the documents couldn't be made, not that a script failed.

**Who holds the copyright, and under what license?**
The skill carries 2026 copyright notices for both Anthropic, PBC and Learning Commons. Its license is Apache-2.0, with complete terms in the LICENSE and NOTICE files.